# How to run a Zoom Video SDK session on Android, from join to cleanup

These steps follow the Android Lifecycle Workflow page in the Video SDK skill of the Zoom plugin for Claude, a partner-built plugin in Anthropic's `knowledge-work-plugins` GitHub repository. They begin once the app holds a token from its backend and has initialized the Zoom Video SDK.

**Join the session.** Supply three inputs: the session name/topic, a display name, and the token. The token is the one that the backend returned at the start of the workflow.

**Wait for success before starting media.** Local media means the device's own camera and microphone. The plugin's instruction is "Start local camera/mic only after successful join." Sending the join is therefore not enough. Until the join has succeeded, the camera and microphone stay unstarted.

**Let events drive remote rendering.** Remote users are the other people in the session. Render them when events indicate that media state has changed. The trigger that the workflow names for this step is the event, which makes it the part of the lifecycle where the app reacts to what it is told.

**Clean up on either kind of exit.** The workflow names two ways out of a session, leave and disconnect, and gives them the same treatment. In both cases, unsubscribe the listeners and release resources.

These four actions are steps 3 through 6 of the plugin's six-step operational sequence. Three of them carry a condition: local media depends on a successful join, remote rendering depends on media state events, and cleanup follows a leave or a disconnect.